**Reporting my personal info showing up in a Claude answer. What should I send Anthropic?**

Provide as much relevant detail as you can, because Anthropic uses it to assess the request. Anthropic asks for information such as:

- your name
- your email address
- screenshots or details of the Claude response that shows your personal data
- the prompt that was used
- the URLs referenced

Anthropic then looks at the specific circumstances of your request in accordance with local legal requirements, and it may decline if it has a lawful reason to do so. These instructions come from Anthropic's privacy guidance for consumer products such as Claude Free, Pro and Max, including Claude Code used from accounts on those plans.